**Q: Same prompt, same tools, Claude Sonnet 5.5. Our high-effort configuration shows users fewer status lines than the low-effort one. Is the parser dropping them?**

The effort level itself can explain the gap. Progress updates are the short notes Claude writes between tool calls, and Claude Sonnet 5.5, like the other models that support them, writes fewer at higher effort. Claude can also skip the update before any tool call.

To rule out the parser, check how the text is returned. On Claude Sonnet 5.5, notes longer than a sentence or two arrive as `thinking` blocks, and the default `display: "omitted"` leaves them empty. `display: "updates"` with the `thinking-display-updates-2026-08-18` beta returns their text, and `type: "between_tools"` does so without a beta on this model. For more updates at high effort, request them in the system prompt.